**`zra:write:conversation` and `zra:write:file`**

`zra:write:conversation` is the Zoom Revenue Accelerator granular OAuth scope for adding a conversation, and it also comes as `zra:write:conversation:admin`. The granular scopes reference in the partner-built Zoom plugin for Claude lists it for both routes: adding by file ID or download URL, and adding by meeting record URL or meeting UUID. A separate scope, `zra:write:file` or `zra:write:file:admin`, covers the upload endpoints "Upload IQ file", "Upload iq multipart file" and "Initiate and complete a multipart upload".